Collecting files from a third party, emailing a file, or handing out a link that is preview only, allows download, needs a password or carries an expiration date can each be done from Claude. These sharing features belong to the connector for Voltn, a European file sharing and collaboration platform, where requests for outside files go through deposit links.